**Q: Only my own messages count toward how much Claude Code can remember in a conversation, right?**

No, more than that counts. The limit you mean is the context window: the total amount of text the model can hold at once. In Claude Code that total includes your prompts, Claude's replies and any files Claude has read. Once the window fills up, older content is compacted or dropped.

To see where the space is going, run `/context`, which visualizes what is currently loaded into the window and where it is being spent. Two commands manage it. `/compact` summarizes the conversation so far to free up room, and `/clear` wipes the conversation history so that you start fresh.